**Which credential can create a federation rule?**

An administrator who holds only an Admin API key cannot add a federation rule through the Claude API, because that key type is refused. What the request needs is an OAuth access token scoped to `org:admin`. Running `ant auth login --scope org:admin` produces one, and so can an existing workload identity federation rule. With that token, the administrator sends `POST /v1/organizations/federation_rules`, the beta endpoint named Create Federation Rule, and the new rule, which binds an outside OIDC identity to Anthropic, belongs to the caller's organization.